Out of habit, a developer at an online bookstore types `yes` the moment Terraform asks. Today she is creating an Amazon S3 bucket for the Claude workspace behind the shop's recommendation chat, and she wants to know what deserves a pause.

The Terraform file is for customer-owned storage in Enterprise Frontier Safeguards (EFS, in beta), which keeps Sealed Safety Data in a bucket in her company's AWS account. From the file's folder, she runs the commands from the Claude Console's **Connect storage** dialog, which already contain her values, and she leaves the file unedited. She reads the plan before confirming, on this apply and on each later one. If the first plan lists anything to destroy, she stops.

A good run ends with `Apply complete!` followed by outputs that include the bucket's name, its region, and the KMS key's ARN.